Serving a degraded status while holding commands in a queue is the fallback for a Zoom meeting service whose dependency has gone down. Ahead of that comes the primary response, opening the circuit breaker so that calls to the failing dependency stop for a time. The Zoom plugin's reference "Distributed Meeting Creation and Event Processing with Fallbacks" (anthropics/knowledge-work-plugins) places this pair in its fallback matrix under the failure "Dependency outage".